Not every Claude feature answers in prose. One may return JSON, another may produce a file, and for an agent the result of interest may be its tool trajectory. Since an eval grades each output, its builder needs to know in advance which of these forms, plain text included, will come back. Reading the function, endpoint or script that generates the result (the entry point) reveals the flow's output shape.